The earnings-analysis skill, from Anthropic's anthropics/financial-services repository, is meant for requests that mention an "earnings update", "quarterly update", "earnings analysis", "Q1/Q2/Q3/Q4 results" or a post-earnings report. Three cases are excluded. An "initiation report" calls for a different skill. A "flash note" or "quick take" is a different format. A company that is not already covered needs an initiation first.